Claude Cowork, which Anthropic's Founder's Playbook describes as the tool for knowledge work that pulls from many sources and produces something finished, has a role once a founder has gathered a batch of customer interviews. The guide advises running the full set of notes through Claude Cowork to surface recurring themes, contradictions, and the strongest signals in both directions. The founder then takes that synthesis back to Claude and asks it to flag where the founder's own read of the data might be pattern-matching to what they want to hear.